Scanning a log of the day's stoppages, a production supervisor wants to tell which lines were exported from the plant's own systems and which were added after someone diagnosed a breakdown. The rows share the same stoppage columns, so layout alone does not settle it.

The claude-for-manufacturing plugin in anthropics/claude-plugins-official records the origin in `source_system`, a required string field of its downtime record contract (`downtime-record.md`). A record produced by the `breakdown-diagnosis` skill carries `breakdown_diagnosis`. Export rows carry `mes_export` or `historian_export`. The two kinds appear together because the `daily-production-report` skill treats a diagnosed stoppage as a row in the same log as MES or historian export events, with identical stoppage fields. A diagnosis row from the contract's worked example shows the field beside the also required `source_ref`:

```yaml
source_system: breakdown_diagnosis
source_ref: "diagnosis/2026-09-08/HAAS-VF4-02"
```